`onReceiveChatMsg`, `onReceiveTranscriptionMsg` and `onReceiveTranslateMsg` are the chat and communication events of the Zoom Meeting SDK Web Client View. The first delivers chat messages, the second transcription and the third translation. In the `zoom-meeting-sdk-web-client-view` skill of the Zoom plugin for Claude, each is registered by passing its name and a callback to `ZoomMtg.inMeetingServiceListener`.

```javascript
ZoomMtg.inMeetingServiceListener('onReceiveChatMsg', (data) => {
  console.log('Chat message:', data);
});
```